**Before I pitch my team on rewriting our agent as one batched call, what's the catch in Anthropic's own example?**

The catch was reliability. In the Anthropic cookbook's worked example, a tool loop was flattened into a single Claude API batch request by fetching the tools' inputs ahead of time. Cost fell to roughly half that of the interactive configuration. The flattened run, however, held its pass rate less firmly, because removing the loop changes how the model reasons. Present both results to your team. The figure is directional and comes from one workload, so it is not a guarantee for yours; run your own eval on the flattened design and read cost and pass rate together.